Lena, a backend developer at a property-management startup, wants typed classes for her organization's Claude limits. So far she has been guessing field names from a colleague's log output.

The shape that she needs is the response of the Claude API endpoint `GET /v1/organizations/rate_limits`. It has two top-level fields: `data`, an array with one `OrganizationRateLimit` entry per group, and `next_page`, a pagination cursor that is a string or `null`. Each entry has five fields: `type` (always `rate_limit`), `id`, `group`, `limits` and `models`. With placeholder values, a 200 response looks like this:

```json
{
  "data": [
    {
      "id": "id",
      "group": {
        "id": "id",
        "display_name": "display_name",
        "type": "model_group"
      },
      "limits": [{ "type": "type", "value": 0 }],
      "models": ["string"],
      "type": "rate_limit"
    }
  ],
  "next_page": "next_page"
}
```

Her classes should allow `null` for both `models` and `next_page`.